**Q: If the CoCounsel Legal connection is down, the research skill stops rather than carrying on without it. Is that right?**

Yes. The `cocounsel-legal:deep-research` skill, which runs Westlaw Deep Research in the CoCounsel Legal plugin, lists one prerequisite: the `cocounsel-legal` MCP server must be connected. Claude is instructed to verify that the server is available before it starts any research. If the server turns out not to be connected, the skill's instruction is to inform the user and stop. The check comes first in the process, ahead of the call that starts a research run.